Grace, an analyst, charts daily blocked and unchecked Claude requests for her company. One afternoon both lines drop to zero for a stretch, and she is tempted to report a quiet period. The gap may instead come from the Inference hooks circuit breaker. Inference hooks send requests to the organization's own endpoint for inspection, and the breaker suspends inspection when calls to that endpoint cross a failure threshold.

While the breaker is tripped, no per-request Inference hooks activities are recorded in the Compliance API feed. Requests follow the organization's failure handling setting: fail open allows them through uninspected, and fail closed rejects them. Grace checks for a trip near the start of the gap:

```
GET /v1/compliance/activities?activity_types[]=inference_hooks_circuit_breaker_tripped
```

If one appears, the empty stretch reflects suspended inspection and says nothing about request volume.